# Configuration review: Entra ID broker sign-in for Claude Desktop on 3P

An administrator submits these draft settings for Claude Desktop on 3P on Windows and macOS devices. The goal is Workforce Identity sign-in, where users reach Google Cloud's Agent Platform (formerly Vertex AI) with their Microsoft Entra ID identity.

| Key | Draft value |
| - | - |
| `inferenceProvider` | `vertex` |
| `inferenceVertexProjectId` | `your-gcp-project` |
| `inferenceVertexRegion` | `us-east5` |
| `inferenceVertexCredentialsFile` | `/path/to/sa-key.json` |
| `inferenceVertexWorkforceAudience` | `//iam.googleapis.com/locations/global/workforcePools/POOL/providers/PROVIDER` |
| `inferenceVertexWorkforceAuthFlow` | `broker` |
| `issuer` in `inferenceVertexWorkforceOidc` | not yet filled in |

**Comment 1: two credential sources.** The provider, project and region are all present, as required. However, the `vertex` provider takes exactly one credential source, and this draft has both a service-account key and Workforce Identity. Remove `inferenceVertexCredentialsFile`.

**Comment 2: the issuer.** The `broker` value runs sign-in through the OS identity broker instead of the system browser, an option for Entra ID on Windows and macOS. It requires the `issuer` to be `https://login.microsoftonline.com/TENANT_ID/v2.0`. The app's broker sign-in needs no loopback redirect URI, and the token exchange at `sts.googleapis.com` stays the same.

**Comment 3: delivery of the project ID.** `inferenceVertexProjectId` is a string, available since Claude Desktop 1.2581.0, that holds the Google Cloud project ID for Vertex AI inference. It needs no user approval when set in an MDM profile, the local configuration file or the Enterprise Admin Console. If a bootstrap server delivers it, the value applies only after the user approves it, unless machine-scoped device management set that server's address. The `trustBootstrapDelivery` key overrides that default.